Which helper is the expensive one? A developer maintaining a PHP site for a beekeeping-supplies catalog has an agent that splits product-description work across several parallel workers, and she has been timing each worker with her own stopwatch code.

Claude Managed Agents (beta) already tracks this. Each session thread has its own `usage` object carrying `list_cost` and `active_seconds`, just as the session does. The spelling depends on the SDK language:

| Language | Names |
| --- | --- |
| Java, PHP | `listCost`, `activeSeconds` |
| C#, Go | `Usage`, `ListCost`, `ActiveSeconds` |

In PHP she reads `listCost` and `activeSeconds` from each thread's `usage` and ranks the workers. One caution applies: per-thread figures are rounded independently and leave out the session's running-time cost, so they don't add up exactly to the session's list cost, which remains the authoritative figure.